**Dependencies for the Claude Financial Data Analyst are installed. Where does my API key go, and how do I launch it?**

Put the key in a file named `.env.local` in the root directory of the project. The Claude Financial Data Analyst quickstart, from Anthropic's claude-quickstarts repository, expects this line, with your own Claude API key replacing the placeholder:

```env
ANTHROPIC_API_KEY=your_api_key_here
```

Once that file exists, start the development server:

```bash
npm run dev
```

Then point your browser at http://localhost:3000 to see the running app.